**I heard Adam Ward's weekly sales digest at Anthropic came out of a hackathon. Is that right?**

Yes. The digest, a personalized weekly briefing for sales reps, began at an Anthropic marketing hackathon, which Ward described as dedicated time to rebuild repeatable processes and workflows with Claude Code. He huddled with his team and they gave the problem one hour, which he said "made all the difference." Ward, a field marketer, holds that casual, often peer-led learning opportunities like hackathons allow for experimentation and exploration that people wouldn't otherwise carve out time for in their day-to-day work, and he said his own team was no exception.